Working out what a federated Claude API access token (prefixed `sk-ant-oat01-...`) may do takes two lookups. First, read the scope that the matched Workload Identity Federation rule grants. Second, read the role of the service account that the token acts as. Keep only what both allow. If the role reaches further than the scope, the extra reach is lost, because a minted token can never go beyond the rule's scope. The two fields to check are the rule's `oauth_scope` and the account's `organization_role`.